**Worked example: the Claude Code diff mod in a slow repository**

Suppose the `/diff` pane, drawn by Claude Code's built-in diff mod, is open on a large repository with commits, and Claude lands an edit.

*The fetch.* The mod usually reads the whole tree twice: `git diff --numstat`, whose rows also supply the totals, and `git ls-files` for untracked files. One further `git diff`, restricted to the paths of the files shown, usually provides the hunks. If the listing is too long for the host to return whole, the mod runs `--shortstat` afterwards. From then on, fetches of that comparison base run `--shortstat` first; a count of 480 changed files gets listed, while 620 does not, since the limit is 500.

*The wait.* Say the reads, hunks excluded, took 2 seconds. That exceeds 150 ms, the delay that already groups refreshes, so the next fetch caused by an edit, a command or a moved HEAD waits 2 seconds after this one ends. Had the reads taken 45 seconds, the wait would stop at 30. Three edits landing during the wait are read when it ends, so the pane still finishes on the latest state.

*Timeouts.* If git times out and nothing is read, the wait is at least 10 seconds. Consecutive timeouts double it to 20, then 40, up to a minute.

*Skipping.* Opening the pane, running `/diff`, switching the base, `/clear` and `/resume` bypass the wait, though each still queues behind a fetch in progress. An open nobody asked for, such as the automatic one after a first edit, bypasses it only on its first ask; later asks hold until the wait ends, and then one runs. The built-in panel has no such wait.